**Returning plain Python values from an MCP resource**

Someone writing a JSON resource for a Model Context Protocol (MCP) server might expect to build the JSON string by hand before returning it. That step is unnecessary in Python. In the example below, `list_docs` hands back a `list[str]` of document IDs taken from `docs`, with no conversion code, and the client receives a JSON list of file names.

```python
@mcp.resource(
    "docs://documents",
    mime_type="application/json"
)
def list_docs() -> list[str]:
    return list(docs.keys())
```

Serialization of resource return values is handled automatically by the MCP Python SDK.